Twelve lines is the most diff text that one step will display in Replay Theater, the edit-review mod for Claude Code in Anthropic's anthropics/claude-code-playground repository. A longer diff ends with "… N more lines", where N is the count left out. Context is trimmed too: an unchanged line survives only beside a change, and "⋯" stands in for any skipped stretch. The authors added these limits because a Write call can replace a whole file.